Wen runs release automation for a small mobile games studio. She wants only pushes to the main branch of one specific repository to obtain Anthropic tokens, and the identity token her CI system issues carries those details as named text fields.

The `anthropic_federation_rule` resource in the Anthropic Terraform provider (public beta) handles this with `match.claims`, a map of `{claim: value}` pairs. A claim is a named field in the verified JWT, and each pair is an exact match against a top-level claim:

```terraform
match = {
  claims = {
    event_name          = "push"
    ref                 = "refs/heads/main"
    repository_id       = "123456789"
    repository_owner_id = "987654321"
  }
}
```

One limit matters for Wen's later plans. Only string-valued claims can be matched through this map. If she needs to test a claim whose value is not a string, she has to use `match.condition`, a CEL expression over the claims.